A regional sales director spends Monday mornings in a chat with Claude drafting her weekly update, and she keeps switching to another window to copy in current figures about her deals. She wants those figures available in the conversation itself. Her team's data lives in Salesloft, and Salesloft has a listing on the Claude marketplace at claude.com/marketplace/plugins/salesloft. Its tagline reads "Query live data about deals, engagement, and pipeline."

The listing says it gives access to a user's live Salesloft data directly inside Claude, so she can ask her questions where she is already writing and get answers from live data. To set it up, she opens the listing and selects "Add to Claude", which opens in a new tab.